`Anthropic::FilePart` is a wrapper in the Anthropic Ruby SDK that lets a developer control the file name, the content type, or both when uploading a file to the Claude API. It is built from the file contents plus the `filename:` and `content_type:` keywords, then passed as the `file:` argument. The `"..."` below stands for the desired content type.

```ruby
anthropic = Anthropic::Client.new
file = Anthropic::FilePart.new(File.read("/path/to/file"), filename: "/path/to/file", content_type: "...")
file_metadata = anthropic.files.upload(file: file)
```